**Briefing: Agent Skills**

**What they are.** Anthropic's guide "Building effective AI agents" describes Agent Skills as modular capability packages. They give an agent specialized knowledge, workflows and tool integrations beyond its base capabilities. The agent draws on a Skill when it needs one, so a team does not have to write all of its domain expertise directly into prompts.

**How they combine.** Skills are composable, meaning that they can work together on a complex task and invoke one another as needed. The guide's example is a chain of three: a compliance skill might call a document analysis skill, and that skill in turn uses a specialized extraction skill. The result is a hierarchy of capability with no monolithic implementation.

**When to use them.** Four situations are named:

- Domain-specific expertise, such as financial analysis, legal review or scientific research
- Standardized workflows that an organization has refined
- Specialized tool integrations, including databases, APIs and internal systems
- Industry-specific best practices and compliance requirements

**Where they fit.** Both single-agent and multi-agent architectures can use Skills. A lone agent gains an extension of its baseline capabilities. Where several agents work together, each can be configured with the skills that match its specialization: risk assessment skills for a financial analysis agent, for instance, and CRM integration skills for a customer support agent.

**Maintenance.** A Skill can be updated independently, with no rewrite of agent logic, and it can be shared across multiple agents. The guide adds that this lets capabilities scale as an organization's needs evolve.